**The `resource` parameter in MCP authorization**

`resource` comes from Resource Indicators for OAuth 2.0 (RFC 8707), which Model Context Protocol (MCP) clients MUST implement under version 2026-07-28 of the authorization specification for HTTP-based transports. It states explicitly which target resource a token is requested for. Three requirements apply to the parameter:

1. It MUST appear in both authorization requests and token requests.
2. It MUST identify the MCP server the client intends to use the token with.
3. It MUST use that server's canonical URI, as defined in RFC 8707 Section 2.